### EFS workspace: what can't be undone?

*Short version please. Which parts of creating the workspace are one-way?*

Two workspace effects of setting up Enterprise Frontier Safeguards (EFS) on Claude Platform are permanent.

1. **Access Transparency.** This feature records when Anthropic personnel access covered data. It turns on for the workspace along with EFS, and it stays on permanently.
2. **The customer-managed key.** Using your own encryption key is optional, but once a key is attached to the workspace, the attachment can't be reversed.

You don't choose the first one separately, because it comes with turning EFS on. The second is your decision, so confirm that you have the right key before you select it in the Claude Console or set `external_key_id` in the Admin API request that creates the workspace.